Successful calls are the signal that an old management key for a Claude organization can go. Take a nightly job that lists members through the Admin API: give it the new key, run it, and look at the results. If the new key lacks a scope that an endpoint needs, the call fails with `403 Forbidden` and the error message names the scopes that the endpoint accepts. Making this check before deleting anything is the second step of replacing an Admin API key, for Console and Enterprise keys alike.